Audit logs on a Claude Enterprise plan automatically track all retention-related actions and changes. An organization that uses custom data retention controls, the feature that sets how long Claude stores chats and projects, can access these logs to monitor two things: changes made to the retention settings and data deletion events.